Messages from seven services other than email, namely Slack, Teams, WhatsApp, Instagram, Messenger, TikTok and X, can reach an AI assistant through the same single connection that carries a user's mailboxes, provided that the user's plan has business channels added to it. This claim comes from the Claude marketplace listing on claude.com for the Mailopoly plugin.